**Logging prompt cache use per request while the answer streams in Claude Code**

Seeing how many tokens each model request read from the prompt cache and wrote to it means a Claude Code mod has to pass the response along piece by piece and still get the final counts. An async generator does both, which is why a streaming event's handler takes that form. In the JavaScript below, `yield* next(e)` relays the stream and then gives back the completed result, and the `if` ignores results lacking token counts. The event is `turn.step`.

```javascript
on('turn.step', async function* ($, e, next) {
  const result = yield* next(e)
  if (result.usage) {
    $.ui.log('cache read ' + result.usage.cache_read_input_tokens + ' · wrote ' + result.usage.cache_creation_input_tokens)
  }
  return result
})
```